**I heard Claude Code's implementation of MCP-served skills was published along with the proposal. Where's the pull request?**

The proposal links no pull request for it. SEP-2640, the Model Context Protocol (MCP) Skills Extension created on 2026-04-23, described the Claude Code implementation as prototyped internally at Anthropic and not yet public.

Claude Code was one of four prototype hosts that the SEP listed. These are host applications that read `skill://` resources and surface those skills alongside filesystem skills. The other three have public pull requests:

* gemini-cli: olaservo/gemini-cli#1
* fast-agent: evalstate/fast-agent#815
* codex: olaservo/codex#1

All four were listed as prototypes. The SEP is Final and is kept as a historical record, so the "not yet public" note describes Claude Code's status when the proposal was written.